Spotting wallet-and-asset pairs whose roll-forward is out of balance in TRES Finance means reading one column, "Historical Close - Expected Close", for anything other than zero. The tres-report-analyzer skill in the TRES Finance plugin for Claude Code asks Claude to tally passing and failing balance IDs, pick out the five biggest gaps, and say whether particular wallets or platforms account for a cluster of them. That column lives on the Roll Forward Reconciliation tab of the Ledger Reconciliation report.